Between appointments, a dog groomer types a short request to Claude: she wants a sales brief. She knows what she is after and has no time to be sent to a different tool first.

This case is called direct invocation in the content-strategy skill of Anthropic's Small Business plugin. The instruction reads: "If the owner asks for a sales brief, run this and return the brief. Don't route them anywhere."

The plugin includes a router that understands plain English and picks a skill, but here Claude is told to run content-strategy itself. That means pulling the sales data, identifying top performers and slow movers, layering in seasonality, and returning the 30-day brief. The groomer gets the document she asked for from the skill she reached.